Usage charges in Zoom Phone have three report APIs: Get call charges usage report, Get SMS/MMS charges usage report and Get fax charges usage report. Alongside them sit Get operation logs report, List past call metrics, Get call QoS, List call queue analytics and List an account's inbound blocked statistics. The OAuth permission that the partner-built Zoom plugin's Classic OAuth Scopes reference (anthropics/knowledge-work-plugins) lists for these eight APIs is `phone:read:admin`, "View all users' phone information".